Claude Sonnet 5.5 proved sensitive to its effort setting, the control that trades cost for intelligence, when Anthropic ran it on an internal agentic-coding benchmark of 370 repository tasks on September 24, 2026. At `medium`, an attempt cost $0.16 USD, about 48% of the cost at the default of `high`. The score fell to 62.7%, about 15 points under the 77.8% reached at `high`. Each level was run with one attempt per task.